# The anatomy of an `AgentDefinition` in the Claude Agent SDK

A subagent in the Claude Agent SDK is a separate agent instance that the main agent spawns for a focused subtask. Each entry in the `agents` option of `query()` is an `AgentDefinition`, and only two of its fields are mandatory. Both are strings. `description` says in natural language when the agent should be used, and `prompt` is the system prompt that sets its role and behavior. Every other field is optional.

```typescript
const agents = {
  "query-tuner": {
    description: "Performance specialist for slow database queries.",
    prompt: "You analyze slow queries and propose specific fixes.",
    model: "opus",
    effort: "high",
    memory: "project",
    maxTurns: 20
  }
};
```

**Model.** The `model` field overrides the model for one agent. It takes a full model ID or an alias such as `'fable'`, `'opus'`, `'sonnet'`, `'haiku'` or `'inherit'`. With `'inherit'`, the agent runs on the model of whichever agent spawned it. With no `model` at all, Claude Code chooses according to its subagent model order.

**Reasoning and permissions.** `effort` accepts `'low'`, `'medium'`, `'high'`, `'xhigh'`, `'max'` or a number. `permissionMode` sets the permission mode for tool execution inside the agent, although the subagent inheritance rules determine when that mode applies.

**Memory and MCP.** `memory` selects a memory source, which is one of `'user'`, `'project'` or `'local'`. `mcpServers` adds MCP servers, given by name or as inline config, on top of any that the agent inherits.

**Turn limit.** `maxTurns` caps the number of agentic turns. An agent that reaches the cap stops, and Claude Code returns its output marked as partial. That marking requires Claude Code v2.1.246 or later. The agent can be resumed to continue.